**Q: If I rerun a classifier in Claude Approvals because I doubt its answer, does that freeze the merge until the new result is in?**

Don't rely on that. After you comment `@claude approvals rerun <classifier>`, for example `@claude approvals rerun claude/code_review` for Code Review, the classifier's earlier answer can keep counting until the new answer arrives. A pull request whose **Claude Approvals** check is already passing can therefore merge while the rerun is still in progress.

A rerun is a billed request for a fresh answer, and it isn't a hold. If the new result matters to your decision, keep in mind that the merge can happen before it shows up.